# Worked example: a finance team builds its own Claude Cowork plugin

A finance team has several recurring jobs, and one senior analyst knows how each should be done. The team wants that knowledge in a Claude Cowork plugin, which is a packaged set of skills built around a job.

**Checking first.** Before building anything, the analyst opens the Directory at **Customize → Plugins**, since the organization's admin may already have published plugins for the organization. In this case no existing plugin fits the team's workflow.

**Starting small.** Like most teams, this one begins with a single skill for its most repetitive task, variance analysis. A skill for quarterly reports follows, and later come financial modeling and investment-memo drafting.

**Recognizing the shape.** None of the four skills depends on another. They are simply the ones the team uses most for its recurring jobs, which is one of the two shapes a plugin can take. Bundling them means that a new teammate installs one thing and gets the whole toolkit.

**Packaging.** The analyst works with Cowork to build the plugin. Cowork bundles the skills, includes any connectors the work depends on, and packages everything for easy installation into the analyst's instance of Cowork. With three or four skills and the connectors that matter, a plugin is worth sharing, and this one has reached that point.

**The result.** Once the plugin is installed, Claude knows this team's way of working. The expertise now travels with the install and no longer with the analyst, whose playbook has become a shared toolkit that anyone can install.